Siobhan, a QA engineer, quit Claude Code on Friday with several things in motion: a task scheduled within the session, a shell command running in the background, and a background subagent checking test coverage. On Monday she ran `claude --continue` and expected all of it to pick up again.

When Claude Code resumes a session from its transcript, these are treated differently. Session-scoped scheduled tasks are restored, with some exceptions. Background Bash and monitor tasks aren't restored.

A background subagent, background Bash command, or workflow that ended with the previous process shows up in the resumed transcript as a note that it didn't finish. Siobhan can read those notes to see that her shell command and the coverage subagent were cut off, then start again whichever ones she still needs.